**Memo to a team lead: what an orchestration mode does to token spend (Claude API, Python)**

You asked why the agent prototype uses so many more tokens in some sessions. Those sessions have orchestration mode switched on, following Anthropic's Python example on `claude-opus-5-6`.

The mode covers a whole session rather than one request. While it is active, the example directs `claude-opus-5-6` to give every substantive request maximum thoroughness. The model first scouts the task itself, then by default fans out, meaning that it hands pieces of the work to subagents running in parallel. Each subagent holds its own conversation, so one user message can become many conversations and token usage multiplies. The mode belongs only on work that justifies that cost.

Two instructions in the mode's entry message keep the fan-out from being indiscriminate:

- The model works solo on conversational or trivial turns. The Workflow tool, which launches the subagents, is for substantive tasks.
- The size of a fan-out follows the problem's natural decomposition, not the maximum that the tool allows.

The single file also fixes limits in code. These are the values in a normal run:

| Constant | Value |
|---|---|
| `MAX_MAIN_TURNS` | 30 |
| `MAX_SUBAGENT_TURNS` | 15 |
| `REQUEST_TIMEOUT_SECONDS` | 600 |
| `BASH_TIMEOUT_SECONDS` | 60 |
| `TOOL_RESULT_MAX_CHARS` | 8000 |

The client is created with `client = anthropic.Anthropic()`, and the journal path is `os.environ.get("ORCH_JOURNAL") or "orchestration_journal.json"`.

My recommendation is to leave the mode off by default, turn it on for jobs such as a broad audit of a large codebase, and turn it off when that job ends. With the mode off, the Workflow tool returns to per-request opt-in.